**Q: Can I just put my users' Zoom tokens in the database as they are, or does the Zoom plugin's guidance expect more than that?**

It expects more. The SaaS OAuth guide in the partner-built Zoom plugin, part of Anthropic's knowledge-work-plugins repository, says an app "MUST encrypt tokens at rest". The guide's example `encrypt` function uses the Node.js `crypto` module with the `aes-256-cbc` cipher, reads its key from `process.env.CIPHER_KEY`, and returns hex output.

```javascript
const crypto = require('crypto');

function encrypt(text) {
  const cipher = crypto.createCipher('aes-256-cbc', process.env.CIPHER_KEY);
  return cipher.update(text, 'utf8', 'hex') + cipher.final('hex');
}
```